**Choosing between broad and targeted design prompts for Claude**

Someone who wants a Claude-generated frontend to look less generic overall needs a different prompt from someone who wants to steer only the fonts or hold one visual theme. The Claude Cookbook frontend aesthetics guide (October 21, 2025), whose examples call `claude-sonnet-5-5`, serves both. Precise control calls for an isolated prompt, meaning one limited to a single dimension or theme. General use calls for the baseline that addresses typography, color, motion and backgrounds at once, which the guide calls the full aesthetics prompt.